An automation engineer at a video game studio is tired of jumping between windows. He starts a security test in one place, reads the output in another, and confirms the repair in a third. He would rather keep the whole loop inside the AI workflows he already runs. The Horizon3 NodeZero plugin, listed in the Claude marketplace, is aimed at this problem. Its listing says the plugin lets users "Rapidly launch assessments and ingest results to fuel agentic verification workflows," meaning that test results are pulled in and feed workflows in which an AI agent carries out the checking. The listing presents this as making NodeZero, which runs autonomous penetration tests, a native part of AI workflows. It names three activities that happen without switching tools: launching tests, analyzing findings, and confirming remediation, which means checking that a fix worked.